A ferry operator is adding a timetable assistant to its passenger app. The cloud team wants the production service governed by the AWS roles, policies and audit trail it already runs, while one developer only wants to try prompts from her laptop this afternoon.

Claude Platform on AWS has a method for each need. SigV4 authentication (Signature Version 4, which signs requests with AWS credentials) is the enterprise-native path. It integrates with existing AWS IAM policies, roles and auditing, so it suits the production service. API key authentication is meant for simpler integration paths such as local development and scripts, so it suits the laptop. The developer generates a key in the AWS Console and sets it in `ANTHROPIC_AWS_API_KEY`. Her IAM principal needs the same permissions as a SigV4 caller, plus `aws-external-anthropic:CallWithBearerToken`.